**Connecting custom tools to an agent**

Handing custom tools to an agent in the Claude Agent SDK for Python takes two steps: register the bundle of tools under a server name, then list the individual tools by name. For a bundle called `research_server` that contains a news search tool, the result is:

```python
mcp_servers={"research": research_server},
allowed_tools=["mcp__research__search_company_news"],
```

Both lines are arguments to `ClaudeAgentOptions`. The mapping from name to bundle is the `mcp_servers` option, and the list of names is the `allowed_tools` option.